A confirmation prompt stands between a destructive action and its execution when Claude works on an nCino mortgage pipeline for a loan officer. That is the account in the Claude marketplace listing for the plugin involved, nCino Mortgage LO MCP, which states: "Destructive actions are flagged so Claude prompts for confirmation before they run, so your compliance controls stay intact."